Finance at a game studio asks Lucía, the IT lead, to make sure the design team's desktop usage of Claude lands on the right bill. The studio uses Claude Models on Google Cloud (Anthropic managed) through Claude Desktop on 3P, and she doesn't know which setting decides where charges go.

The setting is `inferenceAnthropicGoogleCloudWorkspaceId`, which the app calls "Claude workspace ID". This string key, available since version 19.9903.0, names the workspace that usage is billed to. Lucía opens the Claude Console, goes to Settings > Workspaces, copies the ID of the intended workspace and uses it as the key's value in the design team's MDM profile. Set that way, it needs no approval from users. The key is labeled Consent required, which matters only when a bootstrap server delivers the value.